# The Knowledge Graph Phase in k12-check-for-understanding

The `k12-check-for-understanding` skill is one of four agent skills in Anthropic's GitHub repository anthropics/k12-teacher-skills, which holds the skills included with Claude for Teachers. It builds a formative check of 1–3 items for a math standard, along with a teacher guide that routes each student response to a next step. Its research happens in Step 2, through the Learning Commons Knowledge Graph connector, which gives Claude access to academic standards across all 50 states and the progressions beneath them.

A reference file named `learning-commons-kg.md` lays out the call sequences for Step 2. That file governs only sessions in which the connector is available. Without the connector, the skill follows a separate not-connected branch written in its SKILL.md.

Once the connector is connected, using the Knowledge Graph is mandatory. All of the calls must run before a single item is designed, and the skill instructs Claude to keep raw results out of the chat.

The phase begins by resolving the teacher's topic to a standard. Claude is told to keep three things from that lookup. The first is the verbatim statement of the standard, which goes into the meta block and is never paraphrased. The second is the standard's code. The third is the `caseIdentifierUUID`, the identifier that every later Knowledge Graph call takes as input. The skill also has Claude confirm that the resolved standard matches what the teacher asked for.

A data-use guardrail in SKILL.md limits what may be said about the research behind the misconceptions and instructional guidance that the Knowledge Graph returns. Publishers, curricula and research datasets alike go unnamed, both in the two files the skill produces and in every chat message.